Getting Enterprise Frontier Safeguards (own storage, own review) and Enterprise Data Controls (Anthropic Human Review off on Anthropic-managed storage) comes down to accepting terms, and only eligible enterprise organizations on Claude Platform can do it. The organization's agreement with Anthropic governs the Enterprise Data Controls beta, with examples being the Service Specific Terms, the Commercial Terms of Service, and the Internal use only terms. Acceptance happens in the Claude Console at platform.claude.com/settings/programs, the Programs page.